**Processing Zoom meetings, webinars and Video SDK sessions with one handler**

To score sentiment, record audio with its gaps filled, or write transcripts in several formats for a Zoom meeting, webinar or Video SDK session, a program first waits for one of three webhook events: `meeting.rtms_started`, `webinar.rtms_started` or `session.rtms_started`. Other events make the `rtms.onWebhookEvent` handler return early. On a match it builds `new rtms.Client()`, attaches callbacks such as `onAudioData` or `onTranscriptData`, and only then calls `client.join(payload)`. JavaScript versions of all three tasks, using the `@zoom/rtms` package, appear in AI Integration Patterns, the file `skills/rtms/examples/ai-integration.md` of the partner-built Zoom plugin (anthropics/knowledge-work-plugins).

```javascript
if (!RTMS_EVENTS.includes(event)) return;
const client = new rtms.Client();
client.join(payload);
```